Omar, a QA tester, has been handed a compiled video bot and told to run it against a test session. Nobody said where the session's name and credentials go or what the fields are called.

The Zoom plugin's `video-sdk/linux` skill, in Anthropic's knowledge-work-plugins repository, keeps session credentials for a Zoom Video SDK bot in a file named `config.json`. The file is placed in the `bin/` directory, which is also where the build output goes.

```json
{
    "session_name": "your-session-name",
    "token": "your.jwt.token",
    "session_psw": "optional-password"
}
```

`session_name` holds the name of the session. `token` holds a JWT, which is generated with Zoom Video SDK credentials from marketplace.zoom.us, so Omar needs those credentials or a token from someone who has them. `session_psw` is the session password, and it is optional.